**We use both the TypeScript and C# cloud add-on packages. Where does Apache 2.0 start for those?**

*Our frontend team has `@anthropic-ai/aws-sdk` and our .NET team has `Anthropic.GoogleCloud`. One rule for both would be nice.*

There is one: each of these Claude API SDK packages moves from the MIT License to the Apache License, Version 2.0 in its own 1.0.0 release.

For TypeScript, the rule covers the platform packages `@anthropic-ai/bedrock-sdk`, `@anthropic-ai/vertex-sdk`, `@anthropic-ai/foundry-sdk`, `@anthropic-ai/aws-sdk`, and `@anthropic-ai/google-cloud-sdk`.

For C#, it covers `Anthropic.Bedrock`, `Anthropic.Vertex`, `Anthropic.Foundry`, `Anthropic.Aws`, `Anthropic.GoogleCloud`, and `Anthropic.Mcp`.

Look at the version number of the add-on package itself. The main C# `Anthropic` package switches at 13.0.0, while `Anthropic.GoogleCloud` switches at 1.0.0. Versions of these packages before 1.0.0 stay MIT.